At month's end, a bookkeeper for a small clinic has to pull invoices from several vendors' websites into one budget and then compare it with the previous month's figures stored on her computer. Anthropic used almost exactly this case to illustrate the Claude Cowork side panel in Claude in Chrome. She asks Claude in Chrome to collect the amounts and dates; it opens tabs for the vendor portals, reads each invoice, and builds the spreadsheet. She then picks up the same session in the Claude desktop app, where she can add files from her computer, or import last month's budget and ask what has changed. The context from the browser work stays with the session as she moves from one surface to the other.